Contradictory rules were among the prompt patterns that hurt Claude Opus 5 in Anthropic's support-desk prompt-audit evaluation, run on 44 tickets in early August 2026. The hand-rolled scratchpad and the retired thinking setting did similar damage. Each pattern is common in prompts written for Claude Opus 4.8 and Claude Sonnet 4.6, and each was added separately to the same clean system prompt. Removing any one of the three gave back 7 to 11 points of accuracy on Claude Opus 5.